Adding a comment, creating a quote, putting an event on the calendar and moving a project through the pipeline are changes that a roofing team can make from a Claude chat, as long as the user's own permissions allow them. The changes are made in the Trussi roofing CRM (customer relationship management system), and the Claude marketplace plugin that carries them out is Trussi AI.